**Step 5 of Intake & Assessment: Medical Necessity Assessment**

In Step 5 of the Intake & Assessment subskill of the Prior Authorization Review skill (anthropics/healthcare), Claude is told to take each coverage criterion in turn, search the extracted clinical data for supporting evidence, assign a status of MET, NOT_MET or INSUFFICIENT, and document the specific evidence and a confidence. The skill's example record looks like this:

```python
{
    "criterion_number": 1,
    "criterion_text": "Imaging findings suggest need for tissue diagnosis",
    "status": "MET",
    "evidence": [
        "1.2cm RUL nodule on CT",
        "Growth from 8mm to 12mm over 6 months",
        "PET-CT SUV max 4.2 (metabolically active)"
    ],
    "notes": "Growth pattern highly suspicious for malignancy",
    "confidence": 95
}
```